**We'd like to see how our MCP server holds up under pressure. I thought the MCP Inspector was only for manual poking around. Can it load test, and is that in the browser UI?**

It can load test, but only from the CLI client. Select that client with `mcp-inspector --cli` and pass `--load`. A family of `--load-*` flags then shapes and judges the run. Examples include:

- `--load-concurrency`
- `--load-duration`
- `--load-rate`
- `--load-scenario`
- `--load-max-p99`

That list is a sample rather than the whole family. The web and TUI clients don't define `--load` or its companions, because the MCP Inspector's whole scripting surface belongs to the CLI. Running `mcp-inspector --cli --help` prints the CLI's help.